**`limit` in List Workspace Rate Limits**

The `limit` query parameter of the Claude API's List Workspace Rate Limits endpoint is an optional number that sets the maximum number of items returned per page. Its minimum is `1` and its maximum is `1000`. If you omit `limit`, every remaining matching entry comes back in a single page, and the response's pagination cursor, `next_page`, is `null`.

```bash
curl "https://api.anthropic.com/v1/organizations/workspaces/$WORKSPACE_ID/rate_limits?limit=100" \
    -H 'anthropic-version: 2026-10-21' \
    -H "Authorization: Bearer $ANTHROPIC_API_KEY"
```